**Q: Hi! I'm new to Eon and my manager asked me to get backups scheduled. I don't really know where to begin. Can the Eon plugin for Claude walk me through it?**

It has a skill for that job, named `backup-policy-creation`. The skill is part of the Eon plugin in the Claude marketplace and guides users through creating a backup policy in Eon. The listing names these parts of the process:

1. Choosing the policy type.
2. Defining the resource selector.
3. Configuring schedules with vaults and retention.
4. Submitting the create request.

Scheduling is therefore one piece of the policy, set up together with vaults and retention, and the guidance extends as far as submitting the request that creates the policy.